**Troubleshooting Claude Code: a gateway session is refused although `"customEndpoint"` is allowed**

*Symptom.* A developer points `ANTHROPIC_BASE_URL` at the company's LLM gateway, and Claude Code (v2.1.285 or later) refuses the session. The machine's managed settings file contains:

```json
{
  "allowedProviders": ["anthropic", "customEndpoint"]
}
```

*Cause.* Listing `"customEndpoint"` doesn't open every host. A session that sends a provider's traffic somewhere other than that provider's own service must match a pin, the term for an endpoint variable's value set in a managed `env` block. A missing pin or a differing value leads to refusal.

*Checks, in order.*

1. Look for the pin. A managed `env` block has to set the variable that names the host, which in this case is `ANTHROPIC_BASE_URL`.
2. Compare the two values. Claude Code admits the session only when its value is the same as the pinned one.
3. Find where the pin is stored. In this case an administrator source on the machine sets the list, so only `env` blocks from the machine's own administrator sources count. A value delivered through server-managed settings is not a pin here. It would count only if server-managed settings were the sole place that sets a list.

*Fix.* Add the gateway's URL as `ANTHROPIC_BASE_URL` in an `env` block of one of the machine's own administrator sources, and have the session use that exact value.

*Related case.* A Cloud gateway sign-in uses the `"gateway"` entry. For its URL, `forceLoginGatewayUrl` in the machine's own managed settings also counts as the pin.